`run_morning_digest.py` implements the scheduled digest in the GitHub repository anthropics/commerce-agents. The digest is not produced by a separate agent. It is one headless turn of the same merchant agent that works with an operator in their back office. The file sits at this path in the repository:

```
merchant-agent/managed-agents/scheduled-digest/run_morning_digest.py
```